Why might a Claude app come out of several tuning rounds scoring better and costing far more? The optimizer was told to raise quality and was never told to care about spend, so it worked on the one target it had. One measured case ended with each deliverable 75% more expensive. The rule that prevents this is "register cost in the objective": a team that wants lower cost states it as a goal of the search.